**Building a workspace picker that covers all Claude Console usage**

A dashboard that lets viewers filter usage by workspace needs an ID for every workspace, the default one included. In a Claude Console organization the default workspace has a real `wrkspc_` ID: rows from the Usage and Cost Analytics API (beta) show it in `workspace_id`, and `workspace_ids[]` filters on it. A picker filled from a plain List Workspaces call will still lack that entry, because the default workspace appears there only when the request passes `include_default=true`.